The `tres-asset-balance-validation` skill, part of the TRES Finance plugin for Claude Code, checks EVM wallet balances recorded in TRES Finance against DeBank and produces a discrepancy report. It requires each wallet card in that report to have two distinct sections. The first is a DeFi Positions box, purple-themed with a `#1a1033` background and a `#7c3aed` border, that holds all position-related rows. The regular tokens table, with the standard balance comparison rows, sits below it.